**I'd like to try building something with Claude artifacts, but I'm staring at a blank page. Has Anthropic suggested any starter ideas?**

It offered three in its June 25, 2025 artifacts announcement: a personalized storytelling app, a coding tutor that adjusts to different learning styles, and a creative writing assistant. Artifacts are shareable apps, tools and games that Claude builds through conversation, and Anthropic's instruction for making any of these three was short: "Just describe your idea to Claude." For more inspiration, the artifacts space in the Claude app's sidebar has curated artifacts that you can browse or customize.